# How to upgrade the Anthropic Java SDK from 2.62.0 to 3.1.0

Several releases between September and October 2026 changed behavior that an existing Java application can notice. Check them in this order.

1. **Look at how the jars are loaded.** Version 2.63.0 (2026-09-15) began publishing the jars as Java Platform Module System (JPMS) modules with a multi-release `module-info`, and gave the platform backend modules their own descriptors. The release listed a breaking change, but nothing changes for an app that uses the SDK on the classpath, including on Java 8.
2. **Review tool and output classes.** Version 2.64.0 (2026-09-18) started rejecting tool and output classes that cannot be instantiated, and introduced `BetaRunnableTool`.
3. **Decide about tracing.** Version 2.72.0 (2026-10-14) added native OpenTelemetry tracing. If the app registers a global tracer provider, the SDK creates spans with it after the upgrade, and those spans are exported with the app's other traces. Requests also receive trace context headers from the global propagator. To opt out, call `.openTelemetry(false)` on the client builder, or set this variable for a client built with `fromEnv()`:

   ```
   ANTHROPIC_OPEN_TELEMETRY=false
   ```

4. **Check stream handling and Google Cloud calls.** In 2.74.0 (2026-10-20) the client began yielding server-sent events whose event names it does not recognize. The Google Cloud module moved to the v1 endpoints and gained the organization endpoint.
5. **Test against the new API version.** Version 3.0.0 (2026-10-21) added support for API version `2026-10-21`, which the release marked as a breaking change.
6. **Finish on 3.1.0.** Released the same day as 3.0.0, it added GraalVM native image support to the client, plus enforcement status, actions and a filter for user profiles.